Extra tokens per task do not have to mean a larger bill if each token is cheaper. On the Claude Platform, one upgrade that Anthropic measured on 478 SWE-bench Pro coding problems at shipped defaults worked this way: the newer model consumed more tokens on each task, but its lower price per token outweighed the increase and left a net saving. The older model was Claude Sonnet 4.6, and the model that gained through price was Claude Sonnet 5.